**Q: How do I test whether Claude Code auto mode's server-side checks survive our gateway?**

Reproduce it from an affected developer's usual shell, on Claude Code v2.1.345 or later. The version matters: older releases can miss a gateway that alters tool-use IDs. Then:

1. Launch a session that goes through the gateway:

```
claude --permission-mode auto
```

2. Before sending any prompt, open `/status` and note the **Auto mode server** row.
3. Ask Claude to run a shell command.
4. Once the reply arrives, open `/status` again and read the same row.

Write down both readings, since the diagnosis depends on the pair, for example `Enabled` twice versus a change to `Disabled` after the reply.